# Troubleshooting: my MCP server follows the specification but fails in Claude

**Situation.** You built a remote MCP (Model Context Protocol) server against the general specification and added it to Claude as a connector. Sign-in or one of its features doesn't work.

**Background.** Claude implements only a subset of the MCP specification. Its client also uses its own callback URL and applies its own size and timeout limits, so conforming to the specification alone isn't enough. Work through the checks below.

**Check the allowed redirects.** If the server uses OAuth, it must allow `https://claude.ai/api/mcp/auth_callback` as a redirect URI for the hosted Claude surfaces. Claude Code uses a loopback redirect instead, so a server that permits only the claude.ai URI is missing the Claude Code case, and one that permits only loopback is missing the hosted case.

**Check how Claude becomes an OAuth client.** Claude is able to register itself with your authorization server using Dynamic Client Registration (DCR). When your authorization server has no DCR support, that route is closed, and you need to give Claude a client identity through one of the other supported methods.

**Check for features Claude doesn't support yet.** These are resource subscriptions, sampling, and advanced or draft capabilities. The last group has two exceptions: Skills over MCP and file transfers. Redesign any feature that depends on an unsupported capability.

**Check sizes and durations.** Compare your tool results and tool call times with Claude's limits.